**Keeping what matters in a long session's summaries**

A developer running a long Claude Code session can influence what its summaries retain. The summaries come from compaction, and the skill is to direct compaction so the important material is kept. Claude Code in Action, the Claude Academy course on long and hands-off sessions, lists this skill among the ways to steer the work.